The microphone button in the Claude Code VS Code extension shows a notice when voice dictation stops by itself, a feature added in Claude Code 2.1.307. Dictation ends on its own in two cases: after 15 seconds without recognized speech, or on reaching the 2-minute limit. The notice says why dictation stopped and that the text so far is kept.